# Message Batches API use cases

The Message Batches API processes Claude Messages requests asynchronously and is especially useful for bulk operations whose results aren't needed immediately. Large-scale evaluations use it to run thousands of test cases. Content moderation uses it to analyze large volumes of user-generated content. Data analysis jobs produce insights or summaries for large datasets with it. Bulk content generation relies on it for large amounts of text, such as product descriptions and article summaries.